**Q: I want to show a full timeline of a Claude Managed Agents run in our dashboard: what the user said, what tools returned, status changes. Feasible?**

Yes. All three items on your list are events, the messages that pass between your application and the agent in Claude Managed Agents (beta). Events include user turns, tool results and status updates. The Managed Agents service keeps the event history for you, and your application can fetch that history in full, so the dashboard can be built from what the service has stored. For activity that is happening right now, results also stream back over server-sent events (SSE) while Claude works.